A request such as "Roll out new-checkout to 10% of users in production" or "Which flags are stale and safe to remove?" can be put to Claude in plain language, and individual skills are reachable directly as `/launchdarkly:<skill-name>`. Beforehand, the user installs the plugin and signs in to LaunchDarkly when the prompt appears. Both sample requests come from the marketplace listing of the LaunchDarkly plugin.